One typo sits in the system prompt of a wedding-planning app's seating assistant, and the developer wants to fix it quietly in place, without the version number moving. Claude Managed Agents does not work that way. An agent object is immutable per version, so an update that changes the agent creates a new version, even for a single corrected word. The existing version is not edited.

```ruby
updated_agent = client.beta.agents.update(
  agent.id,
  version: agent.version,
  system_: "You arrange wedding seating charts."
)
puts "New version: #{updated_agent.version}"
```

This matters wherever the Ruby code names a version. A session created with `agent: {type: "agent", id: agent.id, version: agent.version}` points at the version in that hash, so the developer passes `updated_agent.version` to reference the corrected prompt. All versions can be listed with `client.beta.agents.versions.list(agent.id)`.